# Code review: computing remaining budget from a spend limit row

This Python helper processes one row from the Claude API's List Effective Spend Limits endpoint (`GET /v1/organizations/spend_limits/effective`, available to Claude Enterprise organizations only, not Claude Console ones).

```python
def remaining_dollars(row):
    return int(row["amount"]) - int(row["period_to_date_spend"])
```

**Wrong unit.** The function name promises dollars, but both fields are expressed in the minor unit of the row's `currency`, the ISO 4217 code of the organization's billing currency. For USD that unit is cents. `amount` arrives as a string holding a non-negative integer.

**Crash on fractional spend.** `int("12050.5")` raises an exception, and that is a valid `period_to_date_spend`. Metered usage is not rounded to whole cents, so the string may have as many as three decimal places. Parse it with `Decimal`.

**Crash on a missing limit.** `amount` can be `null`, which says that no limit applies for this row's `period`. Callers must not label the member "unlimited" from that alone. Periods resolve independently, and a row for another period may still cap the same person.

**Overconfident zero.** When the spend reading is temporarily unavailable, `period_to_date_spend` comes back as `"0"`. A zero therefore does not prove that the member has spent nothing, and the full limit may wrongly appear to be available.

A revised version:

```python
from decimal import Decimal

def remaining_minor_units(row):
    if row["amount"] is None:
        return None  # no limit for row["period"] only
    spent = Decimal(row["period_to_date_spend"])  # "0" may mean unavailable
    return Decimal(row["amount"]) - spent
```

With `amount` set to `"50000"`, spend of `"12050.5"` and `currency` `"USD"`, it returns `37949.5` cents.